**Decision guide: does a request fit the Godot Game Design plugin?**

The Claude marketplace listing for the Godot Game Design plugin gives enough detail to check a request against what the plugin says it does. The questions below follow the listing's own claims.

*Is the goal a complete game?* This is the plugin's headline case. The listing says that a person describes a game and gets it finished in Godot.

*What form should the finished game take?* Three are named: a web page that can be sent to friends, an Android app, and a Windows program.

*Is the need smaller than a game?* One of the plugin's components, godot-game-design, is meant for use when someone wants a mechanic or a script made with Godot or GDScript, as well as when they want a full game.

*Is it a question about a Godot project?* Asking how to do something in a Godot project falls within the stated use of godot-game-design, and so does asking how to fix something there.

*Is there only code or an error to paste?* Pasted GDScript and pasted Godot errors are both listed as occasions for godot-game-design.

*Does the work use C# or an add-on?* The listing says that godot-game-design applies in those cases too.

*What does the plugin include, and what does it connect to?* It has two components. Alongside godot-game-design there is Pagespool Game Builder for Godot, and the listing states that this component connects to api.pagespool.com.